SDK-based context compaction (the `compaction_control` parameter in the Claude Agent Python SDK) compresses conversation history into a summary when token usage exceeds a configurable threshold. The Claude Cookbook tutorial dated November 24, 2025 lists two data workloads that it suits. Iterative data processing handles large datasets in chunks, or entities one at a time. Extended analysis sessions examine data across many entities. Summaries do lose some detail, and the tutorial recommends server-side compaction rather than the SDK-based kind when using Opus 4.6.